**Q: Can I just switch on MCP tunnels in my Claude Platform account, or is there some sign-up step first?**

There is a sign-up step. MCP tunnels on Claude Platform are in research preview, and you have to request access before you can try them. The request form is at https://claude.com/form/mcp-tunnels. An MCP tunnel is the feature that routes traffic to MCP servers running inside your private network.

Check which product you are on before you start reading setup instructions. If you use Claude Enterprise, it has its own guide, titled "MCP tunnels in Claude Enterprise", and that is the one to follow. The Claude Console flow of creating a tunnel, registering a CA certificate and retrieving a token is the Claude Platform flow.